Data-narrative alignment is the second of four checks in ib-check-deck, the investment banking deck checker in Anthropic's Pitch Agent plugin. The step has Claude map each claim to the data that is supposed to support it. For a trend statement such as "declining margins", the question is whether the chart actually goes that direction. For a market position claim such as "#1 player", the question is whether revenue and share data support it. The skill remarks, "This is where decks go wrong quietly".